Extended thinking budgets above 32,000 tokens belong in batch processing on Claude Platform. The budget is the `budget_tokens` value that tells an earlier model, such as Claude Opus 4.5, how many tokens to aim to think with. Larger budgets add latency, and requests past that threshold risk timeouts, which batch processing avoids. Extended thinking is deprecated, and Claude 4.7 and later models return a 400 error for requests that use it.